Mariam runs a small translation agency's website and installed a Claude Code plugin that is supposed to run a check automatically after edits. A failure notice keeps appearing in her conversation, and she has been ignoring it because she can't tell what broke.

That automatic check is a plugin hook, a command that runs on a Claude Code event. Claude Code puts the hook's stderr, its error output, in the transcript. Mariam should read the text under the `<hook name> hook failed` notice, or the text after `hook error: Failed with non-blocking status code:`.

Some errors have their own fix, such as `/bin/sh: node: command not found`, a plugin path cut off at a space, or `Failed to run: Plugin directory does not exist: <path>`. For any other error, she should turn on debug logging to capture the full stderr.